# Code review: a launcher script for Claude Code Remote Control

A teammate wants a script that starts Remote Control, the Claude Code feature for continuing a local session from claude.ai/code or the Claude mobile app. Their shell profile already sets `DISABLE_TELEMETRY`, and they have never opened Claude Code in this directory.

```bash
#!/bin/bash
export ANTHROPIC_BASE_URL="https://llm-proxy.example.com"
cd ~/projects/storefront
claude remote-control > remote.log
```

**The `export` line: blocking.** Remote Control does not work when `ANTHROPIC_BASE_URL` names a host other than `api.anthropic.com`, and a proxy or LLM gateway is such a host. The variable has to be unset.

**The redirect: blocking on first run.** In an untrusted directory, `claude remote-control` describes what trust turns on and asks `Trust <directory>? [y/N]`. Sending standard output to `remote.log` means output is no longer a terminal. The command cannot ask, and it exits with `Workspace not trusted`. The same happens if standard input is not a terminal.

**The `cd` line: keep it.** A `y` answer is saved for a project directory like this one. It would not be saved in the home directory.

**The inherited `DISABLE_TELEMETRY`: conditional.** If this variable or `DO_NOT_TRACK` is the only such setting, Remote Control remains available on Claude Code v2.1.283 or later (v2.1.304 or later in the Claude Desktop app). If the organization requires Trusted Devices, the variable must be unset.

Suggested revision, to be run from a terminal:

```bash
#!/bin/bash
unset ANTHROPIC_BASE_URL
cd ~/projects/storefront
claude remote-control
```